`DELETE /v1/organizations/telemetry_destinations/{destination_id}` is the Claude API endpoint named Delete a Telemetry Destination. A telemetry destination is a place to which the API sends spans, and each one has a list of the workspaces it covers. Calling this endpoint removes the organization's destination identified by `destination_id`, and its workspace list is removed along with it in the same operation.